**`betas` in `anthropic_beta_external_storages`**

`betas` is an optional List of String argument of the `anthropic_beta_external_storages` data source in the Anthropic Terraform provider. Its values are sent in the `anthropic-beta` header. They are added on top of two others: `efs-2026-10-01`, which this data source always sends, and whatever the provider's own `betas` setting holds. Leaving the argument out does not remove `efs-2026-10-01` from the header.